**Worked example: rewriting a churn forecast**

The statistical-analysis skill in Anthropic's data plugin (repository anthropics/knowledge-work-plugins) gives Claude guidance on wording numerical results. Its passage "Anchoring on Specific Numbers" uses a forecast of churn, meaning the loss of users or customers over a period, to illustrate false precision. The figures below are the skill's illustrations and are not measurements from a real business.

**The first draft**

> "Churn will be 4.73% next quarter"

According to the skill, this sentence implies more certainty than is warranted. It states a future value to two decimal places and presents it as something that "will" happen. That is false precision: the wording is more exact than the knowledge behind it.

**First repair: give a range**

> "We expect churn between 4-6% based on historical patterns"

Ranges are what the skill tells Claude to prefer over a single point figure. Compared with the draft, this version replaces one number with an interval, says "expect" where the draft said "will be", and names the basis of the estimate, which is historical patterns.

**Second repair: round the figure**

> "About 5%"

Claude is also instructed to round appropriately. The skill observes that "About 5%" is often more honest than "4.73%". The qualifier "often" is part of the guidance, so the claim covers many cases and is not stated as a rule for every number.

**The three wordings side by side**

| Wording | How the skill treats it |
|---|---|
| "Churn will be 4.73% next quarter" | It implies more certainty than is warranted. |
| "We expect churn between 4-6% based on historical patterns" | It is the example of the preferred form, a range. |
| "About 5%" | It is often more honest than "4.73%". |